The Share button on a Claude artifact lets a team view and edit the same artifact together. Clicking it offers two ways to give access: add teammates by their email addresses, or share the artifact with everyone in your organization and then send people the link. Artifacts are pieces of work Claude builds beside a conversation, such as a custom interactive tracker, and each one has its own link.